Timestamps from a sheet-music conversion agent show a staircase: each file conversion begins only after the previous one ends, even though the host has cores to spare.

That pattern is the default for the `ant` CLI worker, which runs tools for a `self_hosted` environment in Claude Managed Agents (beta). The `--max-concurrent-calls` flag says how many tool calls of one session can run at the same time, and it defaults to `1`. A higher value lets calls run concurrently, under the same rules as in the SDK:

```bash
ant beta:worker poll --max-concurrent-calls 6
```

A value of `-1` removes the limit entirely. Placement matters when the poller hands work to an `--on-work` script. In that case `ant beta:worker poll` ignores the flag, so the developer passes it to the `ant beta:worker run` command that the script starts.